To check what Claude remembers, change it, or switch the feature off, a user has three controls over memory: review, edit, and turn off. Memory here means the categorized entries that Claude reads and updates during conversations, which replaced a summary written once a day. All three controls are found in Claude under Settings > Your Claude.